**Checking whether an AWS host can be signed in Claude Tag**

Look at what sits just before `amazonaws.com`. When the region is there, as in `service.region.amazonaws.com`, extra parts ahead of the service name are fine. That covers the Amazon ECR API host `api.ecr.us-east-1.amazonaws.com` and an API Gateway invoke URL host like `abc123.execute-api.us-east-1.amazonaws.com`. S3 virtual-hosted-style endpoints such as `my-bucket.s3.us-east-1.amazonaws.com` work too. Except for certain region-less hosts, other hostnames never get to AWS, because the request fails first. These are the signing rules that Agent Proxy, Claude Tag's request signer, applies to custom connectors using the **AWS SigV4** credential type.